Every time his firm takes on a new matter, a case manager builds the file by hand: the case itself, a folder structure, an opening note, the first document. He is checking how much of this setup Claude could take on.

The tool list of the 8am MyCase plugin answers him. The plugin connects Claude to MyCase, 8am's legal practice management software, and its tools are the named actions that it gives Claude. The case-related creation tools include:

- `create_case`
- `create_case_document`
- `create_case_note`
- `create_case_stage`
- `create_case_status_update`
- `create_case_subfolder`

He describes what he wants in plain language, and the request runs as his own MyCase user. Claude adds records on the Advanced MyCase plan, so he confirms his firm's plan first. A record created by mistake can't be deleted through Claude and must be removed in MyCase.